The `/chronology` skill in Anthropic's litigation-legal plugin (repository anthropics/claude-for-legal) requires a provenance tag, a label showing where a statement came from, on each legal conclusion, deadline and computed date in a chronology. The tag takes one of four forms: `[computed from: <rule cited with tag>]`, `[model knowledge — verify]`, `[user provided]`, or a research-connector tag if the material was retrieved in the current session. The skill also sets a fallback, under which a statute-of-limitations window with no tag defaults to `[model knowledge — verify]`.